Several setup items are still open in Priya's Claude for Government deployment for a county library system, and she can't tell which to tackle first or whether the next move is even hers.

The checklists on the Readiness page (**Settings > Readiness** in the tenant admin portal) are arranged to answer that. In each checklist, the first unfinished required step shows why it is blocked. It then does one of two things: it offers a button that takes the tenant administrator to the page where the fix is made, or it names who the step is waiting on, such as **Waiting on Anthropic**.

The remaining unfinished steps sit under **Also review**, each with its reason. Priya starts with the top step, and if the librarians can't use Claude, she checks the **Also review** steps too.